One night a bakery chain's maintenance script printed no revisions at all for the ordering assistant and still exited as a success. The author had removed `err` from the assignment when the compiler rejected two variables on the left, and had added no check in its place.

The script lists versions of a Claude Managed Agents agent with `client.Beta.Agents.Versions.ListAutoPaging` from the Anthropic Go SDK. That method returns only an iterator, with no error value beside it. A failure is read from the iterator itself, through `iter.Err()`, after the `iter.Next()` loop has ended:

```go
iter := client.Beta.Agents.Versions.ListAutoPaging(ctx, agent.ID, anthropic.BetaAgentVersionListParams{})
for iter.Next() {
    fmt.Println(iter.Current().Version)
}
if err := iter.Err(); err != nil {
    panic(err)
}
```

With the last three lines in place, a failed listing stops the script. `client.Beta.Agents.Update` and `client.Beta.Agents.Archive` differ, since each returns a result and an error directly.